**Three requirements on the Google Cloud side**

Calls from a self-hosted Claude Managed Agents server to Claude Models on Google Cloud (Google managed) depend on three things in the project:

* The Claude models that your agents use are enabled.
* The `aiplatform.googleapis.com` API is enabled.
* The calling identity holds `roles/aiplatform.user`.

Which identity makes the calls is settled by Google Application Default Credentials. On GKE, Cloud Run, or Compute Engine it can be the attached service account, and it can also come from the file that `GOOGLE_APPLICATION_CREDENTIALS` points to. The setup applies with `provider: vertex`.